**Why does the Common Room plugin have a file about my own company? I thought it was for researching other people's accounts.**

The Common Room plugin, in the partner-built folder of Anthropic's knowledge-work-plugins GitHub repository, includes a reference file named my-company-context.md because some of its skills produce better output when they understand the seller too. The file covers gathering three things about the user's company: what it sells, its ideal customer profile (ICP), and its competitive positioning. According to the file, this context lets account research, call prep and outreach be tailored to the user's specific product and value proposition. Research on another account still happens, but the results are shaped by what your company offers and whom it sells to.